curl can call the Compliance API's "Download a Claude-generated file" endpoint, which returns the binary content of a file the assistant created via tool use in a Claude chat. In this command, the shell variable `CLAUDE_GEN_FILE_ID` holds the generated-file id and `ANTHROPIC_COMPLIANCE_API_KEY` holds the key sent as a bearer token:

```bash
curl https://api.anthropic.com/v1/compliance/apps/chats/generated-files/$CLAUDE_GEN_FILE_ID/content \
    -H 'anthropic-version: 2026-10-21' \
    -H "Authorization: Bearer $ANTHROPIC_COMPLIANCE_API_KEY"
```